**Introducing a tool mid-conversation without breaking the cache**

An application on the Claude API may find that prompt caching stops working once a new tool is added partway through a conversation. The likely reason is that the tool was placed at the front of the tools array. The way around this is to avoid adding it later at all. Include the tool in the opening request and have tool search bring it in inline, which requires declaring that tool with `defer_loading: true`.